**Slash commands in the HR Plugin**

Anthropic's HR Plugin, the `human-resources` plugin in the `anthropics/knowledge-work-plugins` repository, provides six slash commands. A slash command is an explicit workflow that the user invokes by name. The six are `/draft-offer`, `/onboarding`, `/performance-review`, `/policy-lookup`, `/comp-analysis` and `/people-report`. They differ from the plugin's skills, which Claude uses automatically when they are relevant.